**Q: In the Zoom Meeting SDK, does `SMART_SUMMARY` mean meeting summaries? And what other AI Companion constants are there?**

A: It does. The AI Companion Integration guide in the partner-built Zoom plugin for Claude (anthropics/knowledge-work-plugins) lists three feature constants for Zoom AI Companion in the Meeting SDK:

| Feature | Description |
|---|---|
| `QUERY` | Ask AI Companion questions |
| `SMART_SUMMARY` | Meeting summary generation |
| `SMART_RECORDING` | Smart recording highlights |

These names appear in the guide's Android example as the features for `getAvailableFeatures()`, a method of `InMeetingAICompanionController`, which is the class that the native SDKs use for AI Companion in embedded meetings. That method returns an `AICompanionFeature[]`.